A translation bureau rolled self-hosted Claude Managed Agents back to 0.16.x on Docker Compose, then archived several finished sessions. Their glossaries are still wanted. The fix for the original problem is ready, and the operator expects the files to survive the next upgrade because automatic deletion is switched off.

That switch is idle cleanup, which removes `/workspace` files after a set idle time, and turning it off doesn't protect these files. The upgrade deletes the volumes of sessions that were archived, deleted, or lost in a database restore, even with `CMA_SANDBOX_WORKSPACE_KEEP=0`.

Releases 0.16.x and earlier don't mount session volumes, the on-disk storage for session files, but the volumes remain on disk. Before upgrading again, the operator copies the volumes of every session in those three groups. For other sessions, the upgrade returns the files to `/workspace`.